A data engineer relies on a script in the repository's git hooks folder to lint every commit. It fired when he typed `/ship` in Claude Code, yet it stayed silent for the fixes that Claude pushed later.

The two stages differ. Claude Code runs `/ship`'s own commit, push, and pull request commands itself, outside the sandbox, and the repository's git hooks run for that commit and push. The later fixes belong to the watch, Claude's ongoing work on the pull request, which `/steward` also starts. There, when Claude acts without a message from him, it writes its fetches, merges, commits, and pushes in this form:

```bash
git -c core.hooksPath=/dev/null push
```

On native Windows the form is:

```bash
git -c core.hooksPath=//./NUL push
```

Git hooks in the repository's hooks folder don't run for those commands.